# A pairing session on error handling with the SDK message thread helper (Java)

Two engineers are finishing a build-automation agent on the Claude API. It uses message threads (beta), where the server keeps the conversation and the SDK thread helper sends only new messages after the first turn.

**Ines:** Does the helper absorb every thread error?

**Marek:** No. It replays after some continue errors such as `thread_not_found`, which means it sends the full conversation again in a new create request. But `thread_fingerprint_mismatch` and `thread_unsupported_request` come through to our code. We would see the first one, a 400 error, if a continue request added or dropped `fallbacks`.

**Ines:** For the second one, I would rather keep working without a thread than fail the job.

**Marek:** Then we create the helper with `unsupportedRequestBehavior` set to `CONTINUE_UNTHREADED`. After `thread_unsupported_request`, it carries on without `thread`. The Python service would write `unsupported_request_behavior` with `continue_unthreaded`, and the C# one `UnsupportedRequestBehavior` with `ContinueUnthreaded`.

**Ines:** Suppose an API error makes a call fail before any response starts. Are my messages still queued?

**Marek:** They are gone. The helper drops whatever we gave to that call, so the error handler has to send those messages again.

**Ines:** That matters for our async tools. We answer a call with a `tool_result` block that has `status: "running"` and send another block for that call later.

**Marek:** Right. If the later block was in a call that failed before a response started, we pass it again like any other message.

**Ines:** And if both blocks were already sent and a replay happens afterward?

**Marek:** The replay resends both kinds as we sent them, the `status: "running"` block and the later block for that call.